**Q: What, if anything, should I hang on to after `agents.create` returns in Claude Managed Agents?**

Keep the agent's ID. Agents are persistent: you create one once and reference it by ID from then on. Save the value that `agents.create` gives you and hand it to every later `sessions.create` call. In Python, the code that handles a request then only starts sessions:

```python
session = client.beta.sessions.create(
    agent=stored_agent_id,
    environment_id=stored_environment_id,
    async_tools={"type": "enabled"},
)
```

Here `stored_agent_id` is the `agent.id` saved earlier, and `stored_environment_id` is the saved `environment.id`. Sample scripts often put both calls side by side, but production code splits them. `client.beta.agents.create` runs during setup and stays out of the request path, meaning the code that executes for each incoming request.